**`provider` on `ModelUsage`**

`provider` names the API backend that served a model. It is an optional string on `ModelUsage`, the type for per-model usage statistics in result messages of the Claude Agent SDK for TypeScript, and it requires Claude Code v2.1.218 or later. Example values are `firstParty`, `bedrock`, `vertex`, `foundry`, `anthropicAws`, `mantle` and `gateway`. The field is typed as a plain string rather than a fixed union.

```typescript
// Field of ModelUsage
provider?: string;
```